With a fixed monthly budget, the developer of a ski-resort planning app has to choose how to improve readings of crowded snowfall graphs: pay for more thinking from Claude Sonnet 5.5, or spend an afternoon letting the model inspect the image up close.

For dense charts, the afternoon is the better investment. Giving Claude Sonnet 5.5 a tool to crop, zoom or run code on the image improves chart accuracy at every level of effort, the setting that governs how much the model thinks. Adding tools also helps more than raising effort does. In testing, the model with tools at `high` effort read charts more accurately than it did without tools at `max` effort, and at a fraction of the cost.

The app can stay at `high`, the Claude API default, and add such a tool. For technical drawings, the tools help only from `high` effort up.